**Q: Is there any tooling that upgrades my project to a newer Claude model, or am I stuck with find-and-replace? We call Claude through Claude Platform on AWS.**

Claude Code can do the migration for you. Its `/claude-api` command accepts a plain-language instruction, so in Claude Code you type something like this:

```text
/claude-api migrate this project to the latest Claude Opus model
```

Claude Code then migrates your code to the newer model. The target model has the same name on Claude Platform on AWS as on the first-party Claude API, for example `claude-opus-5-6` for Claude Opus 5.6, with no Bedrock-style ARN or `anthropic.` prefix to work out.